**What can an access rule be based on?**

A flower wholesaler has two agents: one checks stock and the other places orders with growers. The developer is drafting rules at the company's OAuth authorization server and lists the fields she hopes to see, including the buyer's name and a per-branch workspace.

In self-hosted Claude Managed Agents, a workload authorization grant identifies the agent, not a user. It carries:

- the agent's ID
- a tenant ID
- a workspace ID
- any scope and `aud_tenant` (the authorization server tenant) set on a `wag` vault credential

The buyer is therefore not what the grant represents. Branches can't be told apart by workspace either, because in the documented grant setup the tenant ID and workspace ID are always `default`. The agent's ID is what distinguishes the stock checker from the ordering agent, alongside any scope or `aud_tenant` that she sets.